Cloud cost analysis that once took weeks can be returned in seconds, Anthropic's case study reports, and spending can be traced as far down as a single customer, a single feature or a single code change. Both results are described for Pelanor, a small European software company whose Claude-powered platform for FinOps (cloud cost management) replaces manual analysis with natural language conversation.